**Preparing an AWS account before running Terraform for Claude apps gateway**

Secrets end up in Terraform state when Claude apps gateway is provisioned on AWS, so state is never committed, and shared use calls for a remote backend. Bedrock model access has to be switched on in the console and the one-time use case form submitted; with a cross-region `us.anthropic.*` profile, every region it spans needs that access. The internal gateway hostname needs an ACM certificate. On the network side, the VPC must offer NAT egress and at least two private subnets across different availability zones. These are prerequisites of `examples/gateway/aws/terraform` in anthropics/claude-code.